A junior developer staring at a confusing regular expression has a habit: he copies the line, pastes it into his message, and types out the file's name so Claude knows where it came from. It takes longer than the question itself.

With the Claude Code extension for VS Code, those steps are unnecessary in the default setup. Claude already sees two things without being told: which file is open in the editor, and whatever text is selected. He can highlight the regular expression, go to the prompt box at the bottom of the chat panel, and ask what it matches. This is the default behavior. The extension's Attach Selection setting (Claude Code v2.1.300 or later) and Attach Open File setting can turn it off, and the chat panel withholds text selected in some excluded or ignored files.